**Token counts in the `usage` object of the Claude Messages API**

`usage` is the part of a Claude Messages API response (`POST /v1/messages`) that reports token counts. Four counts sit directly in it: `input_tokens`, `output_tokens`, `cache_creation_input_tokens` and `cache_read_input_tokens`. Two nested objects add more. `cache_creation` has `ephemeral_1h_input_tokens` and `ephemeral_5m_input_tokens`, and `output_tokens_details` has `thinking_tokens`. This excerpt from an example response shows the token fields:

```json
"usage": {
  "cache_creation": {
    "ephemeral_1h_input_tokens": 0,
    "ephemeral_5m_input_tokens": 0
  },
  "cache_creation_input_tokens": 2051,
  "cache_read_input_tokens": 2051,
  "input_tokens": 2095,
  "output_tokens": 503,
  "output_tokens_details": {
    "thinking_tokens": 0
  }
}
```